**Regex vs. BM25 tool search: same input length cap?**

*Quick one. Claude API, built-in tool search tool. Do both search styles share a character limit?*

No, they differ. A regex pattern can be at most 200 characters long, while a BM25 query can run up to 500 characters. Both are the inputs Claude uses to search tool names, descriptions, argument names and argument descriptions for tools to load on demand.

A regex pattern over 200 characters doesn't fail the HTTP request. The API responds with status 200, and the `tool_search_tool_result` block contains a `tool_search_tool_result_error` whose `error_code` is `invalid_tool_input`, the same code that a malformed regex produces. Check the response body for this error, since the status code won't reveal it.